A podcast show-notes service follows a helper agent's output and uses a fixed timer to guess when the helper has finished. The developer wants a real signal for when to stop reading.

Claude Managed Agents (beta) emits `session.thread_status_idle` when a session thread's turn completes and the thread goes idle. A session thread is one thread of a multiagent session, with an event stream of its own. A loop reading that stream breaks on this event, whereas a loop on the session-level stream breaks on `session.status_idle`.

In the Python SDK, with `child_thread` taken from the session's thread list:

```python
with client.beta.sessions.threads.events.stream(
    child_thread.id,
    session_id=session.id,
    event_deltas=["agent.message"],
) as stream:
    for event in stream:
        match event.type:
            case "event_delta":
                print(event.delta.content.text, end="")
            case "session.thread_status_idle":
                break
```

The timer can be removed, since the loop ends when the subagent's turn does.